**Writing type definitions for my handler. What shapes can `target` take in Claude's browser tool calls?**

Two shapes exist, and the `type` field tells them apart. In the Claude API's browser use tool (`browser_toolset_20260801`), member tools that act on a location receive a `target` object. A `CoordinateTarget` has `"type": "coordinate"` with integer `x` and `y` values measured in viewport pixels. A `RefTarget` has `"type": "ref"` and a `ref` value, such as `"ref_2"`, naming an element that an earlier `read_page` or `find` call returned.

```json
{"type": "coordinate", "x": 320, "y": 180}
{"type": "ref", "ref": "ref_2"}
```

Branch on `type` in your handler. Some members accept both shapes and others accept only one: `left_click` takes either, `scroll` takes only a coordinate, and `form_input` takes only a ref.